**Background-session teardown signals in Claude Code**

Background-session teardown in Claude Code covers `claude rm`, `stop` and the idle reap. Version 2.1.160, released on June 2, 2026, improved it to send SIGTERM to running shell subprocesses before sending SIGKILL. Sending the signals in that order lets the cleanup handlers of those subprocesses run.